**Troubleshooting an agentic search harness on the Messages API**

These entries cover a Python loop modeled on the Claude Cookbook's harness for DeepSearchQA and BrowseComp.

**The input token count looks impossibly low.**
This is expected when prompt caching is on. `usage.input_tokens` holds the uncached billed input and nothing else. The bulk of the context shows up in `usage.cache_read_input_tokens`. The Cookbook's three-question run with `claude-sonnet-5-5` logged just 624 input tokens beside 21,863 output tokens.

**Long runs that compact often score poorly.**
Server-side compaction condenses earlier history. Check whether the compaction prompt restates the original question. That restatement is how the harness survives compaction, and at high compaction frequency no other lever matters as much.

**Sandbox state disappears between turns.**
A `pause_turn` stop reason means that the work is unfinished and the loop must call again. The next request needs the same code-execution container, the assistant content so far, and a history trimmed to the last compaction:

```python
if getattr(response, "container", None) is not None:
    request["container"] = response.container.id

messages.append(
    {
        "role": "assistant",
        "content": [b.model_dump(exclude_none=True) for b in response.content],
    }
)
messages[:] = truncate_to_last_compaction(messages)
```

`truncate_to_last_compaction` is the harness's own helper for dropping pre-compaction messages.

**BrowseComp accuracy differs from the published figure.**
The harness's configuration is a good default, but a strict reproduction needs the exact effort tier and compaction trigger at which BrowseComp was reported. Look them up in the model card for the model under test and set the same values.